**Help beyond the typing of code**

Amara is the only developer at a bicycle rental company. She inherited an old booking system and must learn it, plan its replacement, write the code, release it, and keep it running. She has treated AI help as something for the writing step alone and does everything else by hand.

Claude Code, a coding agent that reads a repository, edits files, and runs commands, is designed to assist at every stage of the software development lifecycle, from exploring an unfamiliar codebase to shipping and maintaining production code. The five stages are Discover, Design, Build, Deploy, and Support and scale. Amara can use Claude Code to explore the old system (Discover), plan the project (Design), implement code and tests (Build), manage deployments (Deploy), and debug errors in the running service (Support and scale).